A property manager's Python tool asks Claude about a building, then queries the rent ledger, the maintenance tracker, and the utility provider. The developer notices that the program mostly sits idle while each outside system answers, one after another.

With parallel tool use in the Messages API, Claude's response can hold several `tool_use` blocks, each requesting one tool. Giving each call its own thread makes the waits overlap instead of adding up:

```python
calls = [b for b in resp.content if b.type == "tool_use"]
with ThreadPoolExecutor() as pool:
    results = list(pool.map(run_tool, calls))
```

`resp` is Claude's response, and `run_tool` is the developer's function that runs one tool call and returns its result. This approach is usually safe when the calls only read data and don't depend on each other. Tools that change data or need a set order might be better run one after another.